**Q: I'm making a UGC-style ad in three clips with QuickDesign. How does Claude keep the speaker sounding like the same person across all of them?**

The QuickDesign skill, published in the anthropics/claude-plugins-community repository, has a voice-continuity reference that covers this case. It tells Claude to use Seedance 2.0 R2V (reference-to-video) and its native `audio_urls` parameter, which takes an audio clip as a reference for the voice character Seedance generates. In the QuickDesign CLI that parameter is the `--reference-audio` flag. Claude takes the native audio from your first clip and passes it to the later ones. The reference explicitly rules out chaining text-to-speech (TTS), voice cloning and lipsync for this job, calling that pipeline the wrong tool.